Instructors on an online course platform click a button to draft an entire workbook, choosing among several Claude models. The developer wants to offer an "extra-long workbook" option only where the chosen model can produce it.

The relevant feature is a beta: on the Message Batches API, the `output-300k-2026-03-24` beta header allows up to 300k output tokens. Support goes model by model:

- **Haiku:** Claude Haiku 5.5
- **Sonnet:** Claude Sonnet 5.5, Claude Sonnet 5, Claude Sonnet 4.6
- **Opus:** Claude Opus 5.5, Claude Opus 5, Claude Opus 4.8, Claude Opus 4.7, Claude Opus 4.6

An allowlist of those nine models should gate the option. A higher version number is not a safe test, because Claude Opus 5.6, Claude Sonnet 5.6, and Claude Fable 5.2 are absent from the list. The 300k ceiling applies to batch requests, not the synchronous Messages API.